On the first morning of a rollout, an IT administrator at a logistics firm hears the same complaint from several dispatchers: they paste a link into the Claude tab, and Claude can't open it, whatever the site.

This is how Claude Desktop on third-party (3P) treats Web Fetch, its built-in tool for retrieving a URL, before an egress allowlist exists. The Claude tab refuses every fetch while `allowedEgressHosts` is unset or empty. The fix is to list the hosts that dispatchers need in that key. The app checks each request against the list before sending it, and it checks redirect targets too, so a link that forwards to a second host needs that host allowed as well.

One setup differs. If the firm routes Web Fetch through its own MCP server, that server makes the requests, and `allowedEgressHosts` doesn't limit them.